A maintenance exclusion that blocks minor version upgrades is required on Google Kubernetes Engine (GKE) before you install the `cma-sandboxes` Helm chart for Claude Managed Agents (beta). It guards against an automatic move to the next minor version, after which sandboxes can fail. The cluster must be on GKE 1.35, or on 1.36.3-gke.1767000 or a later 1.36 version. The exclusion can't outlast the end of support for the cluster's minor version, so perform the upgrade yourself before it expires.